Reading through test chats for a wedding venue's booking assistant, a developer spots two habits. One reply said, "Consider that Saturday held at last year's rate," although only the events manager can agree to such terms. Another repeated the couple's home address and phone number when they had merely asked about parking.

Two guardrails for Claude customer support chatbots cover these cases. The first is to avoid contractual commitments: ensure that the agent doesn't make promises or enter into agreements it isn't authorized to make. The assistant, built on the Claude API, can describe dates and packages, while holds and prices are agreed by the manager.

The second is to remove personally identifiable information (PII), meaning details that identify a person, such as that address and phone number. Any PII gets stripped out of responses, with one exception: cases where it is explicitly required and authorized.